**Should new Java code still send `files-api-2025-04-14`?**

*I've been copying that string into every project that touches Claude file uploads, out of habit. Starting a fresh service today and wondering if it belongs there.*

Leave it out. `files-api-2025-04-14` is the old beta header of the Claude Files API, from the period when the feature was in beta. The API has since left beta, and Java code on SDK 2.56.0 or later calls `client.files()` without sending any beta header:

```java
FileMetadata meta = client.files().upload(
    FileUploadParams.builder()
        .file(Paths.get("/path/to/doc.pdf"))
        .build());
```

There is also a behavioral reason to drop the habit. Requests that send `files-api-2025-04-14` get a file's expiry value back only when an expiry is set. Start the new service on SDK 2.56.0 or later.